A logistics company runs an agent on Claude Managed Agents that sorts out shipment exceptions. One afternoon the dispatch dashboard shows a job stuck on "working", although the agent stopped producing anything minutes ago. The developer suspects a hang and starts writing a watchdog timer that marks silent jobs as crashed.

One cause to rule out first is a refusal, the outcome when a safety classifier declines a request. In Claude Managed Agents, a refusal ends the current turn, and the session then goes idle. The agent has stopped working on that turn, so more waiting brings no further output from it.

The dashboard should react to the `session.status_idle` event, which reports the refusal. When `stop_reason.type` or `stop_details.type` on that event is `refusal`, the job can move from "working" to "declined" right away, with no timer involved in spotting this case.